Extended thinking is the deprecated thinking mode of the Claude Messages API, switched on by setting `type` to `"enabled"` in the `thinking` request field. Claude then thinks against a token budget, which the request must supply in `budget_tokens`. The `display` field is optional, and so is `block_binding`, which needs the `thinking-binding-controls-2026-08-01` beta. Some models, such as Claude Opus 4.6, Claude Sonnet 4.6 and Claude Mythos Preview, accept both `"enabled"` and `"adaptive"`. On those models the type to send is `"adaptive"`:

```json
{
  "thinking": {"type": "adaptive"}
}
```